`cargo add anthropic` brings the Anthropic Rust SDK, the crate named `anthropic`, into a Cargo project for calling the Claude API. The Rust quickstart follows it with a second command that adds the Tokio runtime with the `macros` and `rt-multi-thread` features. The program replaces the contents of `src/main.rs`, and `cargo run` executes it.

```bash
cargo new claude-quickstart && cd claude-quickstart
cargo add anthropic
cargo add tokio --features macros,rt-multi-thread
# write the program in src/main.rs
cargo run
```